**Annotated script: comparing two requests with `count_tokens` in the Claude Python SDK**

The script below measures a plain request and a request that carries a client tool, meaning a tool that the developer describes with a `name`, a `description` and an `input_schema`.

```python
import anthropic

client = anthropic.Anthropic()

plain = client.messages.count_tokens(
    model="claude-opus-5-6",
    system="You are a scientist",
    messages=[{"role": "user", "content": "Hello, Claude"}],
)
print(plain.json())  # { "input_tokens": 14 }

with_tool = client.messages.count_tokens(
    model="claude-opus-5-6",
    tools=[
        {
            "name": "get_weather",
            "description": "Get the current weather in a given location",
            "input_schema": {
                "type": "object",
                "properties": {
                    "location": {
                        "type": "string",
                        "description": "The city and state, e.g. San Francisco, CA",
                    }
                },
                "required": ["location"],
            },
        }
    ],
    messages=[{"role": "user", "content": "What's the weather like in San Francisco?"}],
)
print(with_tool.json())  # { "input_tokens": 403 }
```

**The first call.** A system prompt and a greeting total 14 input tokens on `claude-opus-5-6`. The response holds that sum in one field, `input_tokens`.

**The second call.** The `tools` argument sits beside `model` and `messages`. With the `get_weather` definition and the San Francisco question, `claude-opus-5-6` counts 403.

**The `model` argument.** Any active model works on the Claude API. Examples include `claude-fable-5-2`, `claude-mythos-5-2`, `claude-mythos-preview`, `claude-sonnet-5-6`, `claude-haiku-5-5`, `claude-haiku-4-5-20251001`, `claude-opus-4-8`, `claude-sonnet-4-6` and `claude-opus-4-5-20251101`. The 14 and 403 shown here belong to `claude-opus-5-6`.

**Reading the numbers.** Both results are estimates. Creating the actual message may consume slightly more or fewer input tokens. Part of a count may be tokens that Anthropic inserts for system optimizations, and a developer is not billed for those, only for their own content.